Before building on events that Anthropic sends about your organization, check the feature's release status: organization webhooks are a beta, offered on the Claude API. A developer writing Admin API code that registers webhook URLs for, say, customer-owned storage checks needs to know the beta header tied to this feature, which is `webhooks-2026-10-07`.